**Waiting for a usage heartbeat that never arrives**

*I subscribed to a Claude Managed Agents session stream expecting cost updates every few seconds. The agent has been busy for ten minutes and I've had none. Broken?*

Nothing is broken, because `session.usage` is not a heartbeat. In Managed Agents (beta), this event delivers the session's cumulative totals so that you don't have to poll, but no timer drives it. Two situations trigger it:

1. The session is about to go idle. It emits one immediately beforehand, regardless of the stop reason.
2. A thread pauses because the session budget (the session's spend cap) has been reached.

A long stretch of uninterrupted work produces no such event. You can pick it up live on the session stream or read it afterward in the event history.